Claude Opus 3 has a knowledge cutoff of August 2023. A knowledge cutoff is the date up to which a model's training data runs, so Claude Opus 3 was trained on data up until that month. It may not be aware of events or information from after August 2023, and it may not have accurate information when a question concerns more recent events.